Turning on Enterprise Frontier Safeguards (EFS), the beta Zero Data Retention (ZDR) offering for eligible Claude customers, is done one workspace at a time on Claude Platform. There is no need to enable it across the organization, and the remaining workspaces stay as they are, even those on **Legacy ZDR**. The procedure differs for organizations with Legacy ZDR on Claude Models on Google Cloud (Anthropic managed) or on Claude Platform on AWS. They create a new workspace and select **Enterprise Frontier Safeguards** while creating it.